**We've been on Angular for years and recently went zoneless. If I just need to drop a Form.io form into a page, does Claude's Form.io plugin account for that, or does it only know zone.js?**

It accounts for both. The relevant skill in the Form.io plugin is formio-angular-form, which deals with embedding a Form.io form in an Angular application through the `<formio>` component from `@formio/angular`. Change detection is one of its listed topics, treated under zone.js and under zoneless Angular alike. The skill also covers mounting the form, the component's event surface, and the live `Webform` instance.